The compound interest task in the sample report of the Claude Cookbook "Tool evaluation" notebook (September 10, 2025, model set to `claude-sonnet-4-6`) asked for the final amount on $10,000 at 5% annual interest, compounded monthly for 3 years. It was marked ❌. The calculator returned 11614.722313334678 and the agent answered `$11,614.72`, while the ground truth, meaning the expected response, was `11614.72`. The value matched, but the agent's version carried a dollar sign and a thousands comma.